**Start from the kind of organization you administer**

Before generating an admin key for the Admin API, identify where your organization lives. If it is a Claude Console organization, a Console Admin API key is one of the credentials available to you, provided you hold the `admin` role. If it is a Claude Enterprise organization on claude.ai, the key to create is an Enterprise Admin API key. Organizations on the claude.ai Team plan can't use the Admin API at all.